**Conversation approvals in Claude Code auto mode**

An approval stated in conversation means telling Claude that a blocked action is allowed. Auto mode's classifier, the model that reviews actions, reads this as your consent and can clear the block. Wording matters: name the action along with the specific thing that makes it dangerous, such as the branch of a force push. A bare "you can force-push" can leave the block standing. The classifier's precedence order also puts some blocks beyond your approval. To run one of those steps, leave auto mode and answer the permission prompt.